The `is-this-a-problem` skill (product-legal plugin, anthropics/claude-for-legal) lists three everyday phrasings as traps. "Can we add [vendor] to the integration?" may mean the vendor touches a new data category, so Claude is to ask "What data flows to them?" "It's just an internal tool" overlooks that internal tools still process personal data, so the catch is "Whose data does it touch? Employees, customers, third parties?" "We already do something similar" hides the delta, where the issue usually is, so the catch is "Similar how? What's actually different?"